To get a trusted-sources policy in `allowlist.yaml`, listing registries, publishers and licenses seeded from their deployment context, a user spends roughly 15 minutes on setup instead of 2. The same time buys a starter pack of skills calibrated to their practice, preferences for update notifications, and an industry and team-size signal that feeds recommendations. That longer option is the full setup of the cold-start interview in `legal-builder-hub`, the community-skill plugin in anthropics/claude-for-legal.